**What does `CMA_SCHEDULER__CLAIM_POLL_INTERVAL` do? It turned up in notes I inherited for a self-hosted Claude Managed Agents deployment.**

It's the environment variable for `scheduler.claim_poll_interval`. A server that has a free turn slot, meaning room to run another turn, looks in the database for waiting work, and this interval says how often it looks. The default is `1s`, and the smallest allowed value is `50ms`.

Find out which store the deployment uses, since the setting applies only with `store.backend: postgres`. It isn't a setting for the `memory` store. If you want to change the value, use the `scheduler.claim_poll_interval` key in the server's YAML settings file and restart the servers afterward.